`x-server-mounts` is the list in `docker-compose.yml` that you edit to give a credential file to the self-hosted Claude Managed Agents Compose stack. Place the file next to `docker-compose.yml` and add a line like this to the list:

```yaml
- ./gcp-key.json:/etc/cma-server/gcp-key.json:ro
```

After the first colon comes the path inside the container, here `/etc/cma-server/gcp-key.json`. That path is what you set as the variable's value in `.env`, or as the value of the setting that names the file. Then run `docker compose up -d`.